A commercial greenhouse runs its climate controls through a vendor's proprietary scripting language. The grower wants a plain-language summary of each day's sensor readings from Claude, and the developer finds that Anthropic publishes no official SDK for that language. The scripting language can, however, send HTTPS requests with custom headers and a JSON body.

That ability is enough. Raw HTTP requests are the way to use the Claude API when a language has no official SDK, or when a developer needs raw HTTP for some other reason. A cURL command spells out what the script has to reproduce: the URL, three headers and the JSON body.

```bash
curl https://api.anthropic.com/v1/messages \
  -H "Content-Type: application/json" \
  -H "x-api-key: $ANTHROPIC_API_KEY" \
  -H "anthropic-version: 2026-10-21" \
  -d '{
    "model": "claude-opus-5-6",
    "max_tokens": 16000,
    "messages": [
      {"role": "user", "content": "Summarize: bay 3 peaked at 31C, humidity 78%."}
    ]
  }'
```